An engineering manager named Tomás is planning training for four new hires. He has been writing his own check-in questions after each week of reading, and he would rather use material that already tests understanding along the way and marks the finish.

The Claude Academy course "Claude with Google Cloud's Vertex AI" has that structure. It contains 9 quizzes. Eight of them close the course's eight modules, one per module, and the ninth is the final assessment quiz. A completion badge is listed at the end of the course.

For scheduling, Tomás can note that the first quiz, "Quiz on accessing Claude with the API", is listed at 5 minutes. It comes after the Structured data lesson and before the Prompt evaluation lesson, so his hires would take it once they finish the opening module.